# Comparing the four artifacts in the Claude apps gateway AWS example

The `examples/gateway/aws` directory of the anthropics/claude-code repository lists four artifacts for deploying Claude apps gateway on AWS:

```
setup.sh
Dockerfile
gateway.yaml.example
terraform/
```

They fall into two pairs. All four are a working example to adapt, not a supported production deployment.

## The pair that describes the gateway

`gateway.yaml.example` is about settings. It is a config template for the gateway, shaped for AWS, that names Bedrock as the upstream and Okta as the identity provider (IdP).

`Dockerfile` is about packaging. It produces the runtime image for the `claude gateway` binary, and `gateway.yaml` is baked into that image. The names differ by a suffix: the template ends in `.example`, while the file that the image bakes in is `gateway.yaml`.

## The pair that carries out the deployment

`setup.sh` is a script that works through the `aws` CLI. It follows the published walkthrough, found at https://code.claude.com/docs/en/claude-apps-gateway-on-aws, and covers it end to end.

`terraform/` is a directory rather than a single file. It provisions the full architecture and does so with a two-pass apply. Its own documentation, `terraform/README.md`, explains that process.

| Artifact | Role | Detail to remember |
|---|---|---|
| `gateway.yaml.example` | Config template | Bedrock upstream, Okta IdP |
| `Dockerfile` | Runtime image | Bakes in `gateway.yaml` |
| `setup.sh` | Scripted walkthrough | Uses the `aws` CLI |
| `terraform/` | Full architecture | Two-pass apply |